A nonprofit's technology coordinator keeps the organization's plugin catalog on claude.ai. She has turned on `allowManagedPermissionRulesOnly` for Claude Code and wonders whether she must also list that catalog in her policy, so that its plugins keep the tool pre-approvals in their `allowed-tools` field.

She doesn't have to. In Claude Code v2.1.284 or later, an organization's claude.ai marketplace is exempt from `allowManagedPermissionRulesOnly` for that field, with or without an `extraKnownMarketplaces` entry. The exemption covers a marketplace that the organization added and a default marketplace that claude.ai hosts itself.

Two limits apply. The developer must be signed in to that organization for the marketplace to count. A marketplace made of a member's own uploads isn't exempt, so a volunteer developer who uploaded a personal plugin can still get permission prompts for the tools it pre-approves.